**Lab exercise: first Claude API call with spiffe-helper and Idira SWA (Python SDK)**

*Starting point.* A host runs the Idira Secure Workload Access (SWA) Agent. spiffe-helper writes a JWT-SVID, the short-lived JWT carrying a SPIFFE ID, to a file named `token` in `/run/swa-agent/anthropic`. A Workload Identity Federation issuer, rule, and service account already exist in the Claude Console.

*Tasks.*

1. List the environment variables the workload needs.
2. Write the shortest Python program that tests the connection.
3. Say what happens when the SDK needs another access token.
4. State what counts as success.

*Solutions.*

1. Set `ANTHROPIC_FEDERATION_RULE_ID`, `ANTHROPIC_ORGANIZATION_ID`, `ANTHROPIC_SERVICE_ACCOUNT_ID`, and `ANTHROPIC_WORKSPACE_ID` to the matching IDs. Add `ANTHROPIC_IDENTITY_TOKEN_FILE=/run/swa-agent/anthropic/token`. A workload that fetched its JWT-SVID with a token provider function would set the first four and skip the file variable.

2. The constructor takes no arguments, since the IDs and the token path come from the environment:

```python
import anthropic

client = anthropic.Anthropic()

message = client.messages.create(
    model="claude-opus-5-6",
    max_tokens=1024,
    messages=[{"role": "user", "content": "Hello, Claude"}],
)
print(next(block.text for block in message.content if block.type == "text"))
```

Run it where the workload runs.

3. The SDK reads the token file again. This happens for every new access token, while spiffe-helper replaces the file's JWT-SVID before it expires.

4. Two things must be true: Claude replies, and the **Authentication events** tab in the Claude Console shows a successful exchange. A reply with no exchange listed means the SDK used another credential; unset `ANTHROPIC_API_KEY` and `ANTHROPIC_AUTH_TOKEN`, then retry.

*Caution.* Any process that can read the token file can call the Claude API as the workload, so only the workload should be able to read it.